# A conversation about advisors for a Claude Haiku 4.5 executor

Two engineers are adding the beta advisor tool to a Messages API agent. The tool lets their executor, Claude Haiku 4.5, ask a higher-intelligence model for a plan while it works.

**Ines:** Could the advisor be a second Claude Haiku 4.5?

**Tobias:** No. The only Haiku model that it accepts as advisor is `claude-haiku-5-5`. From the Sonnet family it takes `claude-sonnet-4-6`, `claude-sonnet-5`, `claude-sonnet-5-5` and `claude-sonnet-5-6`.

**Ines:** What about the other families?

**Tobias:** There are six Opus choices: `claude-opus-4-6`, `claude-opus-4-7`, `claude-opus-4-8`, `claude-opus-5`, `claude-opus-5-5` and `claude-opus-5-6`. Fable gives us `claude-fable-5`, `claude-fable-5-1` and `claude-fable-5-2`, and Mythos gives us `claude-mythos-5`, `claude-mythos-5-1` and `claude-mythos-5-2`.

**Ines:** I'd try Claude Opus 5.6 first.

**Tobias:** The pair is valid, but check retention. Claude Opus 5.6 is a Covered Model, which means it requires 30-day data retention unless the organization qualifies to use Covered Models with zero data retention.

**Ines:** Claude Haiku 4.5 is the one doing the task, though. Does the rule reach a model that only advises?

**Tobias:** It does. If our organization or workspace doesn't meet the requirement, the request fails.

**Ines:** What would we do in that case?

**Tobias:** We'd name `claude-opus-5-5` instead. Claude Opus 5.5 isn't a Covered Model, and any executor that Claude Opus 5.6 can advise, it can advise too, including Claude Haiku 4.5.